**Q: How many backups of its config does Claude Code keep around? I'd like to know how far back I could recover.**

A: The number to remember is five. Claude Code 2.1.20, released on January 27, 2026, changed config backups to be timestamped and rotated, keeping the 5 most recent copies in order to prevent data loss. Because of the rotation, you shouldn't count on finding anything older than those five. If you go looking for the files, note that Claude Code 2.1.47 (February 18, 2026) moved config backups from the home directory root to `~/.claude/backups/`.